**Does the Claude Agent SDK build my tool's schema from Python type hints? I'm used to decorating a function and being done.**

It doesn't rely on type-hint introspection. Custom tools in the Claude Agent SDK have explicit schemas that you declare yourself, so what you write is what the model sees, with no introspection surprises.

The steps in Python are to define the tool with `@tool`, bundle it as an in-process MCP server with `create_sdk_mcp_server`, and pass that server to the agent through `ClaudeSDKClient` by registering it on the client's options:

```python
options = ClaudeAgentOptions(
    mcp_servers={"expense": policy_server},
    allowed_tools=["mcp__expense__check_policy"],
)
async with ClaudeSDKClient(options=options) as client:
    await client.query("Lunch with Acme, $47")
    messages = [m async for m in client.receive_response()]
```

`policy_server` is that bundled server. Ports from the OpenAI Agents SDK usually involve more boilerplate per tool and less elsewhere.